# Customer and Agent Compared in the Zoom Cobrowse SDK

Every integration of the Zoom Cobrowse SDK deals with two distinct roles. The zoom-cobrowse-sdk skill, from the partner-built Zoom plugin in Anthropic's knowledge-work-plugins repository, sets them side by side. A numeric value called `role_type` tells them apart.

| | Customer | Agent |
|---|---|---|
| `role_type` | 1 | 2 |
| Who it is | The user who shares their browser session | Support staff who view or assist the customer |
| Integration | Website integration through CDN or npm | Iframe (CDN), or npm in BYOP mode only |
| JWT required | Yes | Yes |

**Where they differ.** The customer side is built into the website itself, and either distribution method, CDN or npm, can be used. The agent side is narrower. It can be delivered as an iframe through the CDN, while the npm route for agents is available only in BYOP mode, which stands for Bring Your Own PIN.

**Where they match.** Authentication works the same way on both sides. Each role needs a JWT, the signed token used to authenticate with the SDK, and the skill's key insight is that customer and agent use different integration methods but the same JWT authentication pattern.

**How they interact.** The Remote Assist feature shows how the roles relate during a session. It lets the agent scroll the page that the customer is sharing, and it does so with the customer's consent.